**Three apps, three credentials for Claude in Swift**

*We're building a throwaway demo, an indie app with no servers, and a product that already has a back end. All three use Claude for Foundation Models. Same credential setup everywhere?*

No. The beta Swift package (for the OS 27 betas) gives `ClaudeLanguageModel` an `auth:` argument with three values, and your projects map onto one each. The demo can use `.apiKey` while it stays in development. The serverless app should ship with `.appAttest`, which uses Apple's App Attest service and needs no back end. The product with servers fits `.proxied`, which sends requests through your own back end so the credential is added there.

If the demo ever gets released, move it off `.apiKey` first. Anyone can pull a key out of a shipped app and run requests billed to your account.